**Questions from MCP server authors: when streams and requests end**

The answers describe SEP-2575 ("Make MCP Stateless"), a Final Model Context Protocol (MCP) proposal created on 2025-06-18. It is preserved as accepted, and changes after finalization appear only in the current specification.

**Does my Streamable HTTP server still need a GET endpoint for pushing messages?**
No. The GET endpoint for server-to-client messages is removed in this version, and every HTTP exchange uses POST. Clients open a long-lived notification channel with the `subscriptions/listen` RPC.

**What result do I return to finish a subscription?**
A subscription has no natural completion result. It lasts until the client cancels it, the connection underneath closes, or the server tears it down. A client cancels by closing the server-sent events (SSE) stream on HTTP, or by sending `notifications/cancelled` on STDIO. Connection closure includes an HTTP timeout, a TCP disconnect and the exit of a STDIO process.

**My server is shutting down. What do I owe active subscribers?**
A server that tears down a subscription MUST signal it in the way its transport requires. On HTTP, close the SSE stream. On STDIO, send `notifications/cancelled` that references the request ID of the subscription.

**A client cancelled a request while my handler was still running. Must it halt instantly?**
Halting is a recommendation: the server SHOULD stop the work as soon as practical. The messaging rule is strict, however. Once a request is cancelled, the server MUST NOT send anything more for it, which rules out a late progress notification or a final result.